"I removed the file, so we're clean," a developer at a print-on-demand shop tells her team. Earlier that day she had pasted a supplier's API key into the persistent notes of the order-routing agent by mistake.

She has finished half of the job. The notes are a memory store, the public-beta Claude Managed Agents feature that keeps small text files (memories) across sessions. Every mutation to a memory produces a memory version, an immutable snapshot with a `memver_` ID, and the snapshots made while the key was in the file also need attention.

Cleanup takes two steps: delete the memory, and redact the versions that contain the secret. From then on, the key should be supplied through a vault `environment_variable` credential. Memory content is returned verbatim into future contexts, so a secret stored there is replayed into every later session that mounts the store.